For a class project, a health informatics student must represent a test patient whose diabetes is ongoing and has been confirmed. He cannot tell where "ongoing", "confirmed" and "diabetes" each belong.

Each has its own field and its own code system in the sample FHIR R4 Condition, the resource for a diagnosis, found in the `fhir-developer` skill of Anthropic's experimental Claude for Healthcare plugin. The sample sets `clinicalStatus` to `active` from the `condition-clinical` system and `verificationStatus` to `confirmed` from the `condition-ver-status` system. The diagnosis goes in `code` as SNOMED CT `73211009` (Diabetes mellitus) from `http://snomed.info/sct`.

```json
{
  "resourceType": "Condition",
  "clinicalStatus": {"coding": [{"system": "http://terminology.hl7.org/CodeSystem/condition-clinical", "code": "active"}]},
  "verificationStatus": {"coding": [{"system": "http://terminology.hl7.org/CodeSystem/condition-ver-status", "code": "confirmed"}]},
  "code": {"coding": [{"system": "http://snomed.info/sct", "code": "73211009", "display": "Diabetes mellitus"}]},
  "subject": {"reference": "Patient/123"},
  "onsetDateTime": "2020-03-15"
}
```